Work on organic Facebook Page posts involves planning tasks such as editorial briefs, calendars and experiments, and preparation tasks such as captions, link previews, accessible visuals, approval packets and comment drafts. It also involves review tasks such as post inventory, insights, format reviews and weekly reports. The Claude marketplace lists a plugin that addresses these twelve areas with 12 Agent Skills, under the name Facebook Posts Skills - Automations.app.